**Q: If we set Claude Enterprise retention to 30 days, everything in the Compliance API is gone after 30 days too, yes?**

No. Data reached through the Compliance API follows its own retention model.

The activity feed is kept for six years regardless of the custom retention window you set. So are remote session transcripts, which come from sessions run on Anthropic's servers and not on a member's machine.

Local session transcripts from Cowork and Claude Code work differently. They follow your custom window when you set a finite one, and they are kept six years when you don't. With a 30-day window, local transcripts follow the 30 days, while the activity feed and remote transcripts stay for six years.